Put the authorization values straight into the authorization URL when your app runs on the user's device, waits for the sign-in's result, and is registered as a confidential client. The alternative would be submitting them to `auth.claude.com` in advance, but for a confidential client that call must carry the client assertion (the short-lived JWT that authenticates your app), which the app on the device lacks. That advance submission is the pushed authorization request, or PAR, in the Sign in with Claude beta.